**The export scripts are read only**

The export scripts of the `claude-for-msft-365-install` plugin, `export-addin-data.sh` for macOS and `export-addin-data.ps1` for Windows, are read only. They read Office's storage, where the Claude Office add-in keeps user data, and write only to the folder that the user names. They never modify, move, or delete anything in Office. With no arguments they just print what they found:

```bash
./scripts/export-addin-data.sh                       # macOS: list
```